**Q: A colleague said we have to apply for access before using Claude's fast mode. We're a small team. Where's the form?**

For Claude Fable 5.2, Claude Mythos 5.2 and Claude Opus 5.5 there is nothing to apply for. Fast mode, the faster-output option at premium pricing, comes with a default rate limit for these three models, and that default covers organizations in the Start, Build and Scale usage tiers.

What matters is your organization's usage tier. If you're in the Evaluation tier, fast mode with these models opens up once you move to Start, Build or Scale. This default-limit arrangement is specific to those three models, so don't assume it carries over to others such as Claude Opus 5.